# The MCP server behind a hosted merchant agent

Anthropic's GitHub repository anthropics/commerce-agents can run its merchant agent as a hosted agent on the Managed Agents API (beta). In that arrangement the platform runs the agent loop, and the merchant's back-office systems sit behind an MCP server that the merchant hosts. The reference server is merchant-mcp-server, found in `merchant-agent/managed-agents/`. The hosted agent calls it over streamable HTTP, and the server passes the work to a `MerchantBackend`, the object that connects to the merchant's own systems. By default it serves the mock merchant from the repository's retail example.

Tools are executed by `merchant_agent.executor`. Every connection gets one executor, and so every connection has one provenance record, which certain reads write to and which writes require. The server lists each tool under the description and input schema held in the registry, so the hosted agent works with the same tool contract as the repository's other two paths.

Ten of the tools are reads. `get_business_snapshot` and `query_metrics` record the values that `present_metrics` resolves. `get_campaign_performance` records campaign provenance, `search_listings` records listing provenance, and `get_pending_changes` records change provenance. `get_listing` records provenance along with the full-record read that an edit needs. The remaining four reads are `get_inventory_alerts`, `get_order_issues`, `get_pricing_context` and `recall_memories`.

Some tools are absent from the server. Presentation tools are declared as custom tools in the agent manifest and executed by the merchant's portal, so the server offers none of them and `stage_shows_preview` is off. `load_skill` is missing because the Managed Agents platform loads skills itself. The server also has no `run_analysis` tool.